**Q: I'm new to Claude Code Desktop. I typed something like "see if signup is okay" and expected the live iPhone view to pop up beside the chat, but it didn't. Should I be phrasing this differently?**

Possibly. That live view is the iOS Simulator pane, a public beta feature on macOS, and it may stay closed when Claude doesn't recognize that you want the app run or tested. State the goal explicitly, naming the simulator and the action:

```text
run the app in the iOS Simulator and tap through the signup flow
```

If a clear request like this one still doesn't open the pane, the simulator tooling may be missing, so confirm that Xcode and the iOS simulators are installed.